**Q: I'm new to this. With the Zoho Show plugin, do I have to lay out every slide myself and then ask Claude to fill it in?**

No, at least as the plugin's Claude marketplace listing describes it. The listing says the plugin connects Claude to Zoho Show so that you can build a presentation "just by describing what you need." The deck is then put together from slides, text, shapes, themes and layouts. According to the same listing, all of this happens "without leaving the chat," so you write your description in the conversation with Claude and the deck comes together from there. Layouts and themes are named among the pieces that get assembled, alongside the text and shapes.